# Chat settings in the Compliance API's effective organization settings

The Compliance API endpoint `GET /v1/compliance/organizations/{organization_id}/settings` returns the settings in force for an organization after all policies are applied. Several of its boolean settings, each a single true/false flag, describe chat. The admin labels quoted below can change and can differ between organizations.

The broadest flag is `chat_enabled`, labeled "Chat". It says whether members can use chat, and the same setting decides whether they can use projects outside Cowork. A different flag, `chat_cowork_unified_enabled` ("Chat and Cowork unified"), says whether unified Chat and Cowork is on.

Sharing is split across four flags. `claude_ai_chat_sharing_enabled` ("Share chats") covers whether members can share chats at all. `claude_ai_chat_org_sharing_enabled` ("Share chats with everyone in your organization") covers sharing a chat with the whole organization, unless another restriction prevents it. `claude_ai_chat_external_sharing_enabled` covers sharing with people outside the organization. `claude_ai_integration_sharing_enabled` ("Share chats that use connectors") covers chats in which connectors are used.

Two further names begin with `claude_ai_` but concern Anthropic rather than other people who read a chat. `claude_ai_feedback_collection_enabled` corresponds to "Rate chats" and reports whether members can rate Claude's responses and pass that feedback to Anthropic. `claude_ai_ccr_support_sharing_enabled` is about Claude Code despite its prefix: it reports whether the Anthropic support access setting for Claude Code sessions is on.

None of these values reflects limits that come from a member's role.